**Q: Our company is in the US, but our users are all over. For the country on a Claude API user profile, do I put `US`? And will the API catch an invalid code?**

Use the country of the entity the profile represents, as your platform determines it, not your platform's country. `external_user_details.country` takes an ISO 3166-1 alpha-2 code in upper case, so `US` fits only an entity you place in the US. Only the form is checked: two uppercase ASCII letters, matching `^[A-Z]{2}$`. A lowercase `us` doesn't match, while a well-formed pair of letters isn't tested for being a real country code.

```json
{
  "external_user_details": { "country": "DE" }
}
```

The legacy `user-profiles-2026-03-24` and `user-profiles-2026-08-18` beta headers don't accept `external_user_details`.